The help desk at a cruise line wants one rule for requests made in Claude's web app and a default rule for everything else. A developer tried reading the `User-Agent` header, but it says `anthropic-dlp/1` on every call.

That header is fixed for all Inference hooks requests, the calls Anthropic makes to a Claude Enterprise organization's AI security server for allow or deny verdicts. The origin of a request is in the prompt frame's JSON body, under the `source` object. Its `application` field gives the Claude product, and its `client` field gives the kind of app:

```json
"source": {
  "application": "claude-ai",
  "client": "web"
}
```

In Python, the branch looks like this:

```python
src = frame["source"]
is_web = src.get("application") == "claude-ai" and src.get("client") == "web"
```